To save time, Omar copied an existing node role for the machines that will run his agents' commands. That role can read storage buckets and manage queues, because the original workload needed it.

Nodes that host Claude Managed Agents self-hosted sandboxes should carry the least cloud identity possible. That means a node IAM role or service account whose permissions stop at pulling images and writing logs, so Omar creates a fresh role with only those.

The path to the node's credentials needs closing as well. On EKS, which Omar uses, set the instance metadata hop limit to 1, with IMDSv2 only, so that a pod cannot reach the node's credentials even if a policy slips. On GKE, the measure is metadata concealment or Workload Identity, which the sandbox nodes need anyway.